Two numbers puzzle the maintainer of an open-source translation agent. The headline token totals seem to omit the consulting model's work, and the input total is bigger than any prompt that was sent.

Both follow from how the Claude Messages API reports usage with the advisor tool (beta, header `advisor-tool-2026-03-01`). Top-level `usage` fields such as `input_tokens`, `output_tokens` and `cache_read_input_tokens` add up the executor model's iterations only. The advisor model's tokens stay out of them because they are billed at a different rate.

Take a response whose two executor iterations have 412 and 1,348 input tokens. Its top-level `input_tokens` is 1,760, and the advisor iteration's 823 input tokens are not included. Each executor iteration re-sends the growing conversation, including earlier output, so the sum exceeds any single prompt.

Cost-tracking code should read the per-iteration breakdown in `usage.iterations`.